Annoyed that `terraform destroy` keeps failing, a contractor winding down Terraform use for a museum audio-guide project thinks of simply deleting the bucket's block from the file. He wants the bucket to survive.

Deleting the block would do the opposite. The Terraform setup file for an Enterprise Frontier Safeguards (EFS) customer-held bucket on Claude Platform marks the KMS key, the bucket, its settings and its policy like this:

```hcl
lifecycle {
  prevent_destroy = true
}
```

While those blocks remain in the file, Terraform rejects any plan that deletes or replaces the resources, and `terraform destroy` is no exception. The protection goes away with the block: remove one, and the next apply destroys what it described. To keep the resources and stop managing them with Terraform, he first runs `terraform state rm` on each of them.